**Q: We scored 14 on Anthropic's Life Sciences AI Adoption Index. A colleague says that means we should kick off three to five pilots. Is she right?**

Not at 14 points. The scoring guide for this self-assessment, found in Anthropic's Enterprise AI Transformation Guide for Life Sciences, puts 8 to 15 points in building readiness. Organizations there should secure executive sponsorship and establish governance before launching one or two narrow pilots. Three to five strategic pilots is the advice for moderate readiness, 16 to 29 points, alongside addressing foundational gaps. A score of 30 to 48 points is high readiness, where the recommendation is a comprehensive program with multiple pilots across functions.